A cell in a retail chain's summary table reads 110, and the asset manager reviewing it cannot tell from the number alone whether it means dollars or shops. Anthropic's datapack-builder skill, found in the investment-banking plugin of the financial-services repository on GitHub, tells Claude to decide each data point's number format from its full context. That means reading four things: the tab name, the table title, the column header and the row label. Claude then applies the skill's essential rules, under which money gets a currency format with $, counted things such as stores get a number format with no $, rates get a percentage format, and years are stored as text. When the context leaves Claude uncertain, it examines the original document that the figure came from. The default is cleaner formatting, summed up in the skill as "less is more".